**Q: I was browsing Anthropic's claude-cookbooks repo and ran into a folder called tinyshop. Is that a real product?**

No, tinyshop is sample data. It sits in the claude-cookbooks GitHub repository at `managed_agents/example_data/pr_review/tinyshop` and is a made-up small shop service with a catalog, stock, orders, coupons, payments, shipping, emails and reports. Its README says everything lives in memory in `tinyshop.store.Store`, which can be saved to JSON and loaded again. `tinyshop.app.build_shop()` wires the parts together, and `tinyshop.api.handle()` is the way in. Alongside the code is a `RULES.md` file titled "Rules the code must keep", which lists 35 numbered rules that the sample code is required to follow.